Aisha maintains her company's written policy guidance for Claude. It works, but she suspects it could work better, and she wants an orderly way to improve it.

The skill-creator guide in the plugin-dev plugin of `anthropics/claude-plugins-official` gives a four-step iteration workflow for a skill, a package made of a SKILL.md instruction file and optional bundled resources (scripts, references and assets):

1. Use the skill on real tasks.
2. Notice struggles or inefficiencies.
3. Identify how SKILL.md or the bundled resources should be updated.
4. Implement the changes and test again.

Aisha therefore starts by using the skill on her team's actual work, notes where it struggles or is inefficient, decides whether the fix belongs in SKILL.md or in a file such as `references/policies.md`, then makes the edit and retests. The workflow belongs to Step 6, "Iterate", of the guide's skill creation process.